**Belt and suspenders: I mark the final message block for caching and also set `cache_control` at the request level. Do I get extra caching from the Claude API that way?**

No. When the last block already has an explicit marker with the same TTL (cache lifetime) as the top-level field, automatic caching is a no-op and the request behaves as if only your marker were there. Both default to 5 minutes, so leaving both untouched lands in this case:

```json
// top level of the request
"cache_control": {"type": "ephemeral"}
// last content block of the last user turn
messages[-1].content[-1].cache_control = {"type": "ephemeral"}
```

The duplication does carry a risk. If someone later adds `ttl: "1h"` to only one of the two, the TTLs on that last block disagree and the Claude API answers with a 400.